**Configure** is the signal of access in step 2 of setting up to offer Enterprise Frontier Safeguards (EFS) on Claude Platform. In the Claude Console, the admin selects the organization carrying customers' traffic, opens Programs (platform.claude.com/settings/programs), and checks whether **Enterprise Frontier Safeguards** shows that button. Its presence means the organization has access to EFS. If it's absent, the admin waits a few minutes and reloads the page.